**Q: What exactly is an "MCP Task"? A colleague says it's just a regular MCP tool call with a fancier name.**

It is an MCP tool call, but it behaves differently. In Claude Managed Agents (beta, header `managed-agents-2026-04-01`), an MCP server can run a call as an MCP Task, which can last longer than the usual time limit for an MCP tool. The agent doesn't have to sit still while the task runs, because it can do other work in the meantime. The script that made the call gets the result when the MCP Task ends. The session must have async tools, and the MCP server must support the MCP Tasks extension and protocol version `2026-07-28`.